How can a bash-and-editor harness on the Claude API stop spending a separate turn on each independent tool call? The fix for Claude Fable 5.1 asks the model to do two things: list its next needs privately, and request together everything that does not depend on another result. One sentence covers both, and it belongs at the end of the current request. The exact wording of this batching nudge is: "First privately list what you need next; then request every item that doesn't depend on another's result in this one response."